**How to engineer the system around Claude, following Kepler's method**

Kepler builds Kepler Finance, a research platform that gives financial analysts verifiable answers. These steps restate the practices reported in Anthropic's April 30, 2026 article on the company, when its pipeline used Opus 4.7 and Sonnet 4.6.

**Define each task precisely.** The team found that Claude's results improved when a tightly defined task came with structured domain knowledge, definitions, and hard boundaries between what to resolve and what to escalate. CTO John McRaven explains: "In finance, the model can’t be the whole system. We treat it as one stage in a pipeline whose job is to hand the model exactly what it needs to succeed at exactly that stage."

**Package common workflows as skills.** Kepler's skills are recurring and customizable, and they coordinate between deterministic and nondeterministic stages. One covers enterprise value calculations across complex capital structures, including preferred shares, convertibles and minority interests. Another reconciles segment revenue waterfalls across reporting period changes. Each is idempotent by design, meaning the same input always yields the same output.

**Test every change before production.** Prompt changes, model upgrades and context modifications all run against thousands of cases. Automated pipelines compare Claude's output with known-correct answers at every stage, checking the structured plan as well as the final computed result. A failure can be traced to Claude's reasoning, to the context provided or to downstream execution.

**Keep stages modular.** Kepler separates Claude's reasoning from its deterministic infrastructure, so one stage's reasoning can be improved without touching the others. According to the article, this lets a small team build in weeks what would take a large team months, with Claude doing interpretation that would otherwise call for many domain-specific NLP engineers.